**Q: How does datapack-builder get from management's projections to a Base Case?**

The Base Case in the datapack-builder skill (investment-banking plugin, Anthropic's financial-services repository) is risk-adjusted: Claude applies conservative adjustments to management's projections based on company-specific risk factors. Revenue growth takes a haircut, or reduction, reflecting execution risk and historical forecast accuracy. Margin expansion assumptions are moderated based on industry benchmarks and operating leverage. The other three adjustments are conditional. Capex assumptions go up if growth depends on them, working capital requirements are added if they were understated, and synergy realization is delayed if applicable, based on integration complexity. Every adjustment has to be documented with its rationale and supporting analysis.